**Q: After we retire our Enterprise Frontier Safeguards bucket and pull Anthropic's access, will it be empty, or is there leftover data for me to handle?**

**A:** Expect leftovers. Retiring a customer-owned bucket from Enterprise Frontier Safeguards (EFS, in beta) doesn't empty it, and the two kinds of data leave in different ways:

- **Transcripts and Safety Cases** that are already in the bucket remain until the bucket's lifecycle rules expire them.
- **Sealed Safety Data** remains after you remove Anthropic's access, until you delete it yourself.

Timing matters too: keep the bucket, and Anthropic's access to it, until everything in it is past the retention period and the bucket is no longer listed under **Storage destinations** in the Claude Console.